A server that expects users to paste in a bearer token (`static_bearer`), or that relies on a pure machine-to-machine `client_credentials` grant with no user consent, will not be able to authenticate Claude that way, because Claude's MCP client supports neither. Being spec-compliant is not enough. According to the `build-mcp-server` skill in Anthropic's mcp-server-dev plugin, the client accepts `none` (authless), `custom_connection`, `oauth_anthropic_creds`, `oauth_cimd` and `oauth_dcr`. The skill points to https://claude.com/docs/connectors/building/authentication for complete details.